**Unthread plugin: what can I actually do with it from inside Claude?**

The Unthread listing in the Claude marketplace names three activities that you can carry out directly from Claude. The first is searching conversations, the second is monitoring SLAs (service-level agreements), and the third is analyzing support metrics. In the listing's own words, you can "Search conversations, monitor SLAs, and analyze support metrics directly from Claude." These capabilities are how the listing itself describes the plugin, which appears at claude.com/marketplace/plugins/unthread under the tagline "Manage and automate your support tickets".